**Keeping the layout you liked in a recurring Slack post**

One of Claude's scheduled posts finally looks right, and you want the later ones to look the same. You can name the good post and tell Claude to follow it. If the morning update was the one, write "use the format from your 9am post going forward." The approach works only after a post with the desired shape exists. In Claude Tag, which is Claude in Slack, this is how you point Claude at an existing post as its format.